Suppose two customers each run Claude usage rated at $50 at standard prices, and one of them has a negotiated discount that brings the amount to $45. The first is metered 5,000 units and the second 4,500, while both pay $0.01 USD per unit. The quantity shrinks and the unit price does not. This is how discounts work with Claude Consumption Units (CCUs) on Claude in Microsoft Foundry and Claude Platform on AWS, where the discount is applied during token-to-CCU conversion.